Access you give Claude is one of two routes by which Claude Tag (Claude in a team's Slack channels) reaches other tools after launch; the other is members' personal connectors. With this route, a tool is connected on the Claude Tag admin page using credentials that belong to Claude, not to a person. Claude then works in that tool, and it can also use the tool for work it starts on its own.